Wonder MCP is the connection that links Claude directly to a user's canvas in Wonder, a design plugin from the Claude marketplace. Once connected, Claude can do three kinds of work there. It can inspect what already exists, namely designs, components, variables and documentation. It can create new screens and flows. It can also edit designs in place on the canvas.